**Migration note: carrying web domain limits from the Messages API to Claude Managed Agents**

Teams that already call `web_search` or `web_fetch` through the Messages API know the two fields that limit their reach: `allowed_domains` and `blocked_domains`. In the Messages API, those fields go on the tool in the request. Claude Managed Agents (beta header `managed-agents-2026-04-01`) keeps the field names and moves them to a different place.

*Where the fields go.* A Managed Agent declares its built-in tools through the agent toolset, whose type is `agent_toolset_20260401`. The toolset has a `configs` array, and the domain list belongs on the `web_search` or `web_fetch` entry in that array. The same entries are where you cap how much fetched content enters the context and where you localize search results.

*How large a list can be.* On the agent toolset, one list holds no more than 64 domains, so a longer list needs trimming before the move.

*What an entry means.* An entry takes one of the two lists. With `allowed_domains`, the named hosts are the only ones the tool can reach. With `blocked_domains`, the named hosts are permanently off limits. Because the lists are per tool, searching and fetching can follow different rules.

*What is new: the environment.* Both tools execute on Anthropic's servers rather than in the session's sandbox. Whether the environment constrains them depends on its type:

| Environment | Effect on the web tools |
| --- | --- |
| Cloud, `limited` networking | Its `allowed_hosts` list applies to them |
| Cloud, `unrestricted` networking | No limit |
| Self-hosted | No limit |

The per-tool lists narrow the tools further. An agent in a self-hosted environment therefore needs those lists if you want the agent's own configuration to keep it away from certain sites.